Someone who wants one remote MCP server to work in both claude.ai and Claude Code, while leaving their Claude Code configuration unchanged, can add it as a connector on their claude.ai account. The account is where the connector lives, which is why the Claude Code configuration is not altered. Per the claude.com changelog of Dec 3, 2026, the Claude Code command that creates such a connector from the terminal is `claude mcp add --web`.